**Our policy tool reports success, and I can see the Claude values in regedit one folder below the Claude key. Claude Desktop still acts unmanaged. Did I miss a step?**

The extra folder is the problem. Claude Desktop on Windows reads only values located directly under `HKLM\SOFTWARE\Policies\Claude` or `HKCU\SOFTWARE\Policies\Claude`, and it never reads values nested in a subkey. Some ADMX-based and Policy CSP tooling writes values in exactly that nested way, so the settings can exist in the registry while the app never sees them. Change your delivery so that each value is written directly under the `Claude` key.